**Two actions and 4-5 data points: which MCP App mode?**

A ceiling of 2 actions, both sitting at the bottom, and no more than 4-5 data points are the limits Anthropic sets for the inline card, the compact way an MCP App appears directly in a Claude conversation. The card grows or shrinks to match its content instead of scrolling internally. It stays on a single view without breadcrumbs or drill-ins, and its controls are all visible, with menus and popovers excluded.